**Q: My understanding is that the whole agent file for a Claude Code plugin gets read when deciding whether to dispatch the agent. Correct?**

Not according to the triggering guide in the agent-development skill of Anthropic's plugin-dev plugin. An agent file talks about triggering in two places, and they load at different times. The `description:` field in the YAML frontmatter is loaded into context whenever the agent is registered, and the harness uses that field to decide when to dispatch; the guide says to keep it flat prose. The "When to invoke" section in the agent body is loaded only when the agent is actually invoked. Worked scenarios belong there, written as a bullet list of prose descriptions.